Error wrapping, type safety, and the agentic loop are three jobs that come with giving Claude tools through the Claude API. The loop is the repeated exchange of Claude's tool calls and the results sent back for them. A developer who prefers to have these jobs handled automatically can use an abstraction that the SDK provides for this purpose, called the tool runner.